Anthropic's Claude for commerce page defines Claude's role for a company as "your intelligence layer, not a storefront or checkout." Anthropic states there that it is not interested in owning catalogs, supply chain, or the last mile. It also says that there is no advertising or paid placement of Claude in any agent a company builds.